`inferenceModels`, the managed list of models in Claude Desktop, became quicker to update in v20.12914.0 (2026-12-31). A changed list now reached a running app without a restart, unless a setting that needs a restart changed too. Order also mattered: putting another model first replaced most users' earlier picks for new tasks and Code sessions. Projects and Code folders with a pick of their own were the exception.